**We plan to attach our customer-managed key to a Claude Platform workspace now and tune data retention afterwards. Any problem with that order?**

Yes, reverse it. On Claude Platform, attaching a customer-managed encryption key (CMEK), meaning a key held in your own key management service, also locks the workspace's data retention setting. Attaching can't be undone either, because the key can't be removed or replaced once it is on the workspace.

The workable order is to decide on the workspace's data retention setting, confirm that it is what you want, and only then attach the key. From that point the setting is locked, and your key protects data written after it takes effect.